**Q: My Zoom Video SDK bot will run on a headless Linux box. How does the Zoom plugin's sample set up audio and video for that?**

For a headless bot, the session-join example keeps local video off while connecting audio unmuted. These options live on the `ZoomVideoSDKSessionContext` passed to `joinSession()`:

```cpp
session_context.videoOption.localVideoOn = false;  // Headless bot
session_context.audioOption.connect = true;
session_context.audioOption.mute = false;

// For headless Linux: Virtual audio speaker
// Uncomment if you have implemented VirtualSpeaker class
// session_context.virtualAudioSpeaker = new VirtualSpeaker();
```

The last line suggests a virtual audio speaker for headless Linux, but it ships commented out. Enable it only if you have implemented a `VirtualSpeaker` class.